**Q: My MCP App misbehaves on my iPhone. I assumed the Claude iOS app was a black box with no console. Is there any way to see errors and network requests?**

There is, if you have a Mac. The Claude iOS app displays an MCP App in a `WKWebView`, and Safari's Web Inspector can attach to that web view from a Mac connected to the device. Apple's guide to inspecting iOS explains the setup: https://developer.apple.com/documentation/safari-developer-tools/inspecting-ios

With the device connected, open Safari's **Develop** menu on the Mac and look under your device's entry for the Claude web view. From there you get the console, the network panel and the element inspector, and they work the way they do when you debug on desktop.